Is the model you already use able to run an agent in a browser or on a desktop? Compare its ID with these: `claude-haiku-5-5`; `claude-sonnet-5`, `claude-sonnet-5-5` and `claude-sonnet-5-6`; `claude-opus-4-8`, `claude-opus-5`, `claude-opus-5-5` and `claude-opus-5-6`; `claude-mythos-5`, `claude-mythos-5-1` and `claude-mythos-5-2`; `claude-fable-5`, `claude-fable-5-1` and `claude-fable-5-2`. These fourteen are the supported models for the beta browser and computer toolsets in Anthropic's Python and TypeScript SDKs.